**Balancing token spend and capability in Claude Code**

Spending fewer tokens, or spending more to get greater capability, is a choice that Claude Code exposes as the effort level, with names such as `low`, `medium`, and `high`. For most coding work you can leave the model at its default. Be careful when comparing results after a model switch: the scale is tuned per model, so one level name refers to a different underlying amount on another model. A setting of `medium` on Sonnet 5.5, for example, should not be assumed to equal `medium` on Opus 5.5.